Skill scanning, which checks user-added skills and plugins for malicious content in Claude Desktop on third-party (3P), has two side effects to weigh before turning it on. With scanning on, the app refuses skills and uploaded plugins that fall outside its size and file type limits. It also changes some characters in the skills and plugins that it accepts, and those changes can break them.